A hotel group's HR system creates a ticket for every new hire. Its developer wants the ticket to bring the person into the company's Claude Enterprise organization and close once they have joined. At present, someone emails each hire and asks later whether it worked.

People become members by accepting an invite, or through the organization's single sign-on where that is configured. For the invite route, the Admin API offers `POST /v1/organizations/invites`, which needs the `write:members` scope. Creating the invite sends the invitation email, so the manual message can go.

The invite also tracks the outcome. It reads `pending` at first, `accepted` after the recipient accepts, and `expired` if its `expires_at` time passes first. The server assigns `expires_at`. The HR system can check `GET /v1/organizations/invites/{invite_id}` with the `read:members` scope, close the ticket on `accepted`, and flag it for follow-up on `expired`.